**Is there a browser tool for drafting Claude prompts?** *I'm on a borrowed laptop this week and want to compare two wordings of a product-description prompt.*

Yes. Open the Claude Console at https://platform.claude.com/. It is the part of Claude Platform where you craft a prompt and test it against Claude directly in your web browser. Write the first wording, test it, then swap in the second and compare what comes back. Take care not to confuse the Console with claude.ai, which is the site for people who want to chat with Claude. For writing and testing prompts as a developer, the Console is the right address.